Troubleshooting Claude Code can call for a session free of anything the user has customized. Version 2.1.169 provided a way to launch with CLAUDE.md, plugins, skills, hooks and MCP servers all disabled at once. There are two names for this startup mode: `CLAUDE_CODE_SAFE_MODE`, and the command-line flag `--safe-mode`, which is given as `claude --safe-mode`.